**During a busy hour, the live text in our Claude Managed Agents UI stopped partway, and then the final message was longer. Bug on my side?**

Not necessarily. Event deltas, the beta preview fragments sent while the model generates, are best-effort and might be shed under load. The accumulated preview can therefore fall short of the full reply.

What the platform does guarantee is a prefix relationship. If you concatenate the deltas in arrival order for each `(event_id, index)` pair, the result is a prefix of `content[index].text` in the buffered event. It may equal the whole text, or it may be only the beginning.

So don't promote the preview to a final answer. When the buffered `agent.message` arrives, match it by `id`, throw away the accumulated text, and display the message's own content.